# Reference card: matching Activity Feed events to Plugins API resources

The Compliance API Activity Feed carries events about plugins in a Claude Enterprise organization. Plugin, version, and marketplace IDs in those events equal the IDs returned by the Plugins API, so they can be looked up directly. The table gives the trigger and the matching resource for the events that need care.

| Event | Trigger | Where to look |
| --- | --- | --- |
| `plugin_installation_preference_updated` | An installation setting (who can use a plugin) is set or removed. | Find the plugin by `name` and `marketplace_id`, since the event does not use the plugin's `id`. |
| `marketplace_created` | The first upload creates the library marketplace. | `GET /v1/organizations/plugin_marketplaces/{marketplace_id}` |
| `marketplace_updated` | The default installation setting changes, or an administrator or owner starts a synchronization in claude.ai. | The same marketplace endpoint. |
| `marketplace_deleted` | A marketplace is deleted in claude.ai with its plugins. | Re-list plugins, because no per-plugin events are emitted. |
| `role_assignment_granted`, `role_assignment_revoked` | A share is given or withdrawn in claude.ai. | `GET /v1/organizations/plugins/{plugin_id}/shares` |
| `claude_plugin_archive_accessed` | A member-owned plugin's archive is downloaded. | The plugin's versions. |

Because `marketplace_updated` has two triggers, its presence alone does not show that the default changed.

A marketplace in an event may be missing from `GET /v1/organizations/plugin_marketplaces`. An event can name one that the Plugins API does not list, for example a marketplace of plugins that Anthropic publishes.

Archive events are not a complete download count. A record is not guaranteed, the event concerns member-owned plugins, and no other read through the Plugins API is recorded.